**Files API plus code execution: measured savings on a CSV**

Querying a file through the Files API and the code execution tool was 79% cheaper than pasting it into context in the Claude Cookbook's cost optimization example of August 9, 2026. The test asked for one total from a 5,000-row CSV ledger, using the guide's default Opus model.

| Approach | Input tokens | Output tokens | Cost |
|---|---|---|---|
| CSV pasted in context | 135,201 | 256 | $0.6824 |
| CSV via code execution | 19,764 | 1,790 | $0.1436 |

These costs count tokens only and leave out sandbox container time, which code execution bills separately.